**Decision guide: which attribute of `anthropic_beta_bedrock_agent` to read**

The `anthropic_beta_bedrock_agent` data source belongs to the Anthropic Terraform provider, currently in public beta, and describes a Managed Agents agent on Amazon Bedrock. The cases below match a need to the read-only attribute that answers it.

**If you need the defaults for agent tools,** read `tools.agent_toolset_20260401.default_config`. It holds the resolved default configuration for agent tools and is one of only two attributes in that toolset.

**If you need the settings of one particular tool,** use the toolset's other attribute, the `configs` list. It has nested attributes for `read`, `write`, `edit`, `glob`, `grep`, `bash`, `web_fetch` and `web_search`, eight tools in total.

**If you need to know whether `bash` or `edit` is enabled,** read the `enabled` field in that tool's configuration under `tools.agent_toolset_20260401.configs`. Its type is Boolean.

**If you need the permission policy for executing `bash` or `edit`,** read `permission_policy`, which both configurations expose next to `enabled`. It is a nested set of attributes and not a Boolean.

**If you need the location of a skills folder given as a path,** leave the `tools` list and go to `skills`, the list of skill folders available to the agent. There, `skills.sandbox_path` has one string field, `path`, which is the folder's absolute path.